**Did IFS Nexus Black use Anthropic's Agent SDK for its field service work?**

Yes. According to Anthropic's customer story, the IFS Nexus Black team used the Agent SDK to develop agentic capabilities that can coordinate across multiple field service workflows. The span runs from initial diagnostics to parts ordering and final verification. The story also says that possible use cases extend from the factory floor to disaster recovery efforts. IFS Nexus Black builds AI-powered software for industrial companies, and its flagship product is Resolve, an AI assistant built on Claude that works alongside engineers.